The bot built for a market-research firm joins its Zoom focus groups without trouble, but it is refused when it checks whether it may capture audio and video. Tomás, the IT administrator, gets a ticket asking whether something on his side is blocking it.

A hint appears in the sample code of the Meeting SDK Bot (Linux) guide, from the partner-built Zoom plugin in anthropics/knowledge-work-plugins. Before starting raw recording, the bot checks permission with the Zoom Meeting SDK call `CanStartRawRecording()`. When that call does not return `SDKERR_SUCCESS`, the sample suggests checking whether the Raw Data entitlement is enabled in Admin settings:

```cpp
SDKError canRecord = recordCtrl->CanStartRawRecording();
if (canRecord != SDKERR_SUCCESS) {
    cerr << "[BOT] Cannot start raw recording: " << canRecord << endl;
    cerr << "[BOT] Check: Raw Data entitlement enabled in Admin settings?" << endl;
    return;
}
```

The function returns there, so the bot never calls `StartRawRecording()` or subscribes to media.